**Prefix check and compaction summaries (Claude API)**

The prefix check is how Claude models with preserved thinking, such as claude-opus-5-6, test earlier thinking blocks: each block is checked against the conversation that produced it. Compaction (beta, header `compact-2026-09-04`) puts a summary in place of part of that conversation, which changes what came before the thinking. The prefix check accepts this substitution when the API itself wrote the summary. As a result, thinking blocks in turns that you keep after the compaction block can remain valid.